Mock interviews in a job-prep app run on Claude Opus 5.5, and the developer has an idea for saving money: let Claude Haiku 5.5 write the mid-conversation recaps while Opus asks the questions.

Threshold compaction does not offer that split. This beta Messages API feature summarizes older context when input tokens reach a trigger, and the summary always comes from the model named in the request. No option selects a different or cheaper summarizer. In the Python request below, `claude-opus-5-5` both conducts the interview and writes the summary:

```python
client = anthropic.Anthropic()

response = client.beta.messages.create(
    betas=["compact-2026-01-12"],
    model="claude-opus-5-5",
    max_tokens=16000,
    messages=messages,
    context_management={"edits": [{"type": "compact_20260112"}]},
)
```

The app's cost estimate should therefore treat summarization as work done by Claude Opus 5.5.